**Q: I'd hate to open the thing and face an empty canvas. If I ask for a concept map of my codebase with the Playground plugin, does it come filled in?**

It should. For codebases or domains, the playground skill's concept-map template in anthropics/claude-plugins-official tells Claude to pre-populate the map with real data. That means 15-20 nodes for key concepts, each with real file paths and short descriptions, and 20-30 pre-drawn edges, which are relationships based on the actual architecture. Every node's knowledge level defaults to "Fuzzy", one of the three levels Know, Fuzzy and Unknown. You adjust from there, marking the concepts that you already understand as Know and those that are new to you as Unknown.